**No network interface in the microVM: how does the agent reach anything?**

*I've run plenty of VMs with a virtual NIC. For Claude Code in Firecracker I heard you skip that. What carries the traffic?*

Virtual sockets carry it. In the Firecracker microVM approach to isolating a Claude Code or Agent SDK agent, the agent's VM has no external network interface. It communicates through `vsock` (virtual sockets) instead.

All of the agent's traffic travels over vsock to a proxy running on the host. Before forwarding a request, that proxy enforces allowlists and injects credentials. The proxy is therefore the point where you decide which destinations are permitted, and the credentials are added on the host side, outside the VM that contains the agent.